A packet capture taken at the connector container shows nothing but scrambled bytes. The developer of a board-game café's reservation assistant had hoped to read the arguments that Claude sends to the private tables MCP (Model Context Protocol) server, and now suspects corruption.

The bytes are ciphertext, as expected for MCP tunnels on Claude Platform (research preview, access by request). Inner TLS, a second TLS session inside the tunnel, spans Anthropic's back end and the proxy, the routing container in the café's network, and it terminates at the proxy. The connector, cloudflared, sits between those two ends on the wire. So does the tunnel edge, the Cloudflare servers that cloudflared dials. Both see only ciphertext.

The proxy is the first place inside the network where MCP request payloads are readable. He should look at the proxy or beyond it, toward the tables server, and not at cloudflared.